A logistics company routes its dispatch assistant across several Claude models and wants to tell the model about a road closure halfway through a chat. The developer needs to know which models accept such an update and whether an opt-in flag is required.

The fitting Claude API feature is the mid-conversation system message, a `{"role": "system", "content": "..."}` entry appended to `messages[]`. No beta header is needed. These models support it:

- Claude Opus 5, Claude Opus 5.6, Claude Opus 5.5 and Claude Opus 4.8
- Claude Fable 5, Claude Fable 5.1 and Claude Fable 5.2
- Claude Mythos 5, Claude Mythos 5.1 and Claude Mythos 5.2
- Claude Sonnet 5.6 and Claude Sonnet 5.5
- Claude Haiku 5.5

Claude Sonnet 5 is absent from the list because the feature is not available on it. Availability also depends on the platform, so the router should check both model ID and platform before sending the road-closure entry.